# How to route a fixed Opus version on Amazon Bedrock in Claude Code

The `opus` alias on Amazon Bedrock has moved with Claude Code releases. It was Opus 4.6 in versions before v2.1.154 (Google Cloud's Agent Platform matched this, while Claude Platform on AWS had Opus 4.7). Opus 4.8 arrived on the Anthropic API in v2.1.154 and on Bedrock, Claude Platform on AWS, and Agent Platform in v2.1.207. All four changed to Opus 5 in v2.1.219. By v2.1.354 the alias was Opus 5.6, though EU and Asia Pacific regions on the Bedrock Invoke API could keep Opus 5.5.

To send a chosen version to your own inference profile, follow these steps.

1. Map the version with `modelOverrides`, the setting that pairs an Anthropic model ID with the string sent to the provider:

```json
{
  "modelOverrides": {
    "claude-opus-4-6": "arn:aws:bedrock:us-east-2:123456789012:application-inference-profile/opus-46-prod"
  }
}
```

2. Point the family variable at the Anthropic ID:

```bash
export ANTHROPIC_DEFAULT_OPUS_MODEL='claude-opus-4-6'
```

3. Confirm that clients run v2.1.200 or later. On earlier versions, this variable, `ANTHROPIC_MODEL`, and `--model` bypassed the override map.

4. If managed settings define `availableModels`, place the override in managed settings too. User and project overrides are ignored for IDs passed this way.

The entry takes precedence over inference profiles that Claude Code discovers at startup on Bedrock, and the ARN is passed through as written because it is already provider-native.